**`/chrome` isn't available for me in Claude Code anymore, and neither are the browser tools. Why would that be?**

One explanation is your organization's admin setting. Claude Code 2.1.260 changed Claude in Chrome so that it follows the Claude in Chrome setting that your organization's admin controls. When an admin switches that setting off, three things become unavailable in Claude Code: the `--chrome` flag, the `/chrome` command, and the browser tools.

If all three disappeared once you were on 2.1.260, ask your admin whether Claude in Chrome has been turned off for the organization.